**`CLAUDE_ENV_FILE`**

`CLAUDE_ENV_FILE` makes environment variables persist across commands in Claude Code's Bash tool. Set it to a shell script before you launch Claude Code:

```bash
export CLAUDE_ENV_FILE=/path/to/env.sh
# then launch Claude Code
```

Alternatively, use a SessionStart hook to populate it dynamically. The variable is needed because separate Bash commands don't share a shell process: a value that Claude sets with `export` in one command isn't available in the next one.